**Test plan: validating an application against an Azure-hosted Claude deployment in Microsoft Foundry**

**Scope.** The application will move to a Claude Opus 5.5 deployment that is Hosted on Azure, meaning that Anthropic operates the service on Azure infrastructure. The plan checks each feature the application uses.

| Case | Request uses | Expected result |
| --- | --- | --- |
| 1 | Code execution | `400 Bad Request` |
| 2 | Agent Skills | `400 Bad Request` |
| 3 | Programmatic tool calling | `400 Bad Request` |
| 4 | Files API | `400 Bad Request` |
| 5 | A web search version later than `web_search_20250305` | `400 Bad Request` |
| 6 | A web fetch version later than `web_fetch_20250910` | `400 Bad Request` |
| 7 | An MCP tool that returns an image | No error, image replaced with text |

**Cases 1 to 6.** The error is intended and should not be filed as a platform bug. A workload that depends on one of these features belongs on a deployment Hosted on Anthropic, where all of them are available.

**Case 7.** A status check alone passes this case, so the test has to look at what happened to the image.

**Static check.** Search the codebase for the `fallbacks` parameter. Server-side fallback is unsupported on Foundry under either hosting option, and any use must be rewritten with the client-side fallback pattern.

**Excluded as evidence.** A working Claude Code session does not prove that the application is ready. Claude Code notices Azure hosting and adjusts its feature set automatically, while the application's own requests are sent as written.